JSON Web Tokens (JWTs) are required for authentication by both customers and agents in a Zoom Cobrowse SDK session. According to the Zoom plugin's get-started guide, every one of these tokens has the same header:

```json
{
  "alg": "HS256",
  "typ": "JWT"
}
```

What changes between the two roles is the payload. A customer's token sets `role_type` to 1, and an agent's token sets it to 2.